# Decision guide: how to set up the Claude Code GitHub Action

The Claude Code GitHub Action (`claude-code-action`) runs Claude Code in a repository's GitHub workflows. Four questions settle whether you need it and which setup path to take.

**1. Is the action the product you want?** If your only goal is an automatic review on every pull request with no workflow to write, look at Code Review. For Claude Code sessions on cloud infrastructure instead of your machine, the product is Claude Code in the cloud. Self-hosted GitHub is served by the GitHub Enterprise Server integration.

**2. Where does the git remote point?** The `/install-github-app` command handles github.com repositories only. With a remote on gitlab.com or bitbucket.org, it prints a notice and exits without starting setup. GitLab pipelines are handled by Claude Code GitLab CI/CD.

**3. How do you reach Claude?** Quick setup supports the Claude API and Claude subscriptions. On Amazon Bedrock, Google Cloud's Agent Platform, or Microsoft Foundry, follow the separate setup for using Claude Code GitHub Actions with cloud providers.

**4. Quick or manual?**

| Path | What happens |
|---|---|
| Quick setup | You run `/install-github-app` from Claude Code, and it sets up the authentication secret and the workflow files. |
| Manual setup | You install the app, add the secret, and copy the workflow file into the repository yourself. |

Choose manual setup in any of three cases: you don't run Claude Code locally, `/install-github-app` fails, or you want full control of the workflow files.

Admin access to the repository is required on both paths, so switching to manual setup does not remove that requirement.